`model-check`, the Claude command in anthropics/claude-cookbooks that validates model references in pull requests, has a rule about the form of model ID that Claude suggests. Claude proposes the non-dated alias, an ID with no date suffix, such as `claude-sonnet-5-5`. It never proposes a dated ID, one that ends in a date, such as `claude-sonnet-4-5-20250929`.